`roles` on RBAC groups and `name` on RBAC roles stopped appearing in Admin API responses with Claude API version `2026-10-21`. RBAC stands for role-based access control. Each dropped field has a designated successor: a group object is read through `role_ids`, and a role object through `display_name`. The two changes concern different objects, so code that lists groups needs the first substitution and code that lists roles needs the second.